**Locating the statement to overwrite in a CMEK policy**

When narrowing an Anthropic customer-managed encryption key (CMEK) on AWS KMS to certain workspaces, first ask whether the key is already protecting data; if so, plan for one additional statement in the key policy. Either way, one existing statement gets overwritten with the version that lists allowed workspaces by compartment ID. Find it by its statement identifier, which the replacement keeps unchanged:

```json
"Sid": "AllowAnthropicCMEKCrypto"
```

The statement being replaced is `AllowAnthropicCMEKCrypto`.